**Q: I'm new to the Anthropic PHP SDK. After deleting a message batch I read `id` from the response, but it's deprecated. What should I read instead?**

Read `message_batch_id`. Version 1.21.0 of the Anthropic PHP SDK (2026-12-14) added resource-named ID fields to delete responses, meaning fields named after the thing that was deleted, such as `skill_id` and `message_batch_id`. It deprecated `id` on those responses.

The change spread over later releases. Version 1.23.0 (2026-12-18) added resource-named ID fields to Claude Tag delete responses and deprecated their `id`, and version 1.24.0 (2026-12-21) did the same for more delete responses. Where a delete response offers a resource-named field, use it in place of `id`.